**The `organization` and `usage_tier` variants**

`organization` and `usage_tier` are variants of the `items.scope` and `items.source` blocks in `anthropic_beta_effective_spend_limits`, a data source of the Anthropic Terraform provider. Each has its own nested schema heading, but the schema lists no attributes under it. This is true in both blocks. The other five variants each list one read-only string.

```text
items.scope.organization     (no nested attributes listed)
items.scope.usage_tier       (no nested attributes listed)
items.source.organization    (no nested attributes listed)
items.source.usage_tier      (no nested attributes listed)
```